**Where in the Claude Console do I turn on trace export? Steps, please.**

Trace export to an observability platform is set up by adding an OpenTelemetry destination, which records your OTLP endpoint and how the Claude API authenticates with it. In a Claude Console organization you need the admin role.

1. Open your organization's OpenTelemetry settings page at https://platform.claude.com/settings/opentelemetry.
2. Click **Add destination**.
3. Configure the fields, such as **Provider**, **Span content** and **Workspaces**. **Name** is optional; "Acme's observability platform" is a typical value.
4. Click **Add destination** again to save.

The destination's own page opens once the save completes.